# The knowledge-synthesis skill in Anthropic's enterprise-search plugin

Anthropic's GitHub repository anthropics/knowledge-work-plugins contains an enterprise-search plugin, designed primarily for Cowork, Anthropic's agentic desktop application, and also usable in Claude Code. One of its skills, knowledge-synthesis, lives at `enterprise-search/skills/knowledge-synthesis/SKILL.md` and opens with this frontmatter:

```
---
name: knowledge-synthesis
description: Combines search results from multiple sources into coherent, deduplicated answers with source attribution. Handles confidence scoring based on freshness and authority, and summarizes large result sets effectively.
user-invocable: false
---
```

The skill calls itself "the last mile of enterprise search." Its input is a set of raw hits from connected tools, which the plugin labels with placeholders such as ~~chat, ~~email, ~~cloud storage and ~~project tracker. Its output is one coherent, trustworthy answer written as narrative, with a dated list of sources beneath it.

Two requirements shape that answer. The first concerns traceability: every claim must be attributable to a source. Direct references are attributed inline, in the sentence that makes them, and a list headed "Sources:" closes the answer for completeness.

The second concerns how firmly Claude speaks. The skill ties wording to confidence. When multiple fresh, authoritative sources agree, confidence is high and Claude is to state the finding directly, as in the skill's example: "The team decided to use REST for the API redesign." When the evidence is a single source or is somewhat dated, confidence is moderate. Claude then names what the statement rests on and warns that matters may have moved on. The skill's moderate example says that, based on a discussion in #engineering last month, the team was leaning toward REST, and adds, "This may have evolved since then."